**Session review: moving a Claude Code task to test-driven development**

*Under review:* a Claude Code session that added a document conversion tool, changing `main.py`, `tools/document.py` and `tests/test_document.py`.

**What was done.** The author followed the planning-first workflow. Claude was first asked to examine existing tool examples and helper functions, then to plan the implementation steps, and finally to write the code. That order is correct, and the workflow suits complex features.

**Suggestion.** The author said that edge cases are the main remaining worry. Test-driven development addresses that concern: it helps make code robust and cover cases that nobody thought of initially. It takes more effort up front and dramatically increases Claude's effectiveness.

**How to redo it.** Stash the current changes, then type `/clear`, the Claude Code command that wipes conversation history and resets context. After that, send four requests in order:

```
1. Read the existing tools and helper functions.
2. Think of test cases for a document conversion tool. Do not write any code yet.
3. Implement these tests: <the cases you selected>.
4. Write code that passes the tests.
```

**Notes on the steps.** The first request shares the files relevant to the feature. The second must state plainly that code should wait. The third needs the author's judgment: go through the proposed cases and pick only those that look relevant to the feature, instead of accepting the full list. On the fourth request, Claude iterates on a solution until the selected tests pass.